A chemistry tutoring service generates worked explanations overnight by submitting a large batch of requests to Claude. Some are declined, and the developer spends an afternoon hunting for a switch that would make the batch hand those requests to a different model by itself.

Message Batches on Claude Platform have no server-side fallback, meaning the platform does not reroute a declined batch request to another model. A request declined by a safety classifier returns as `succeeded` with the stop reason `refusal`, and the next step belongs to the developer's code.

The fix is a second pass. After the batch has ended, the code reads the results, collects the refused requests, rebuilds each one with another model such as `claude-opus-4-8`, and submits them in a second batch. In the Python SDK, `client.messages.batches.create(requests=retries)` does the submission, with `retries` holding the rebuilt requests.